**Q: I was chatting with a teammate who swears the Miro connector for Claude has just one tool for code widgets, the one that creates them. Is that all there is?**

Your teammate has undercounted. The Miro connector's listing on the claude.com marketplace shows five tools with the `code_widget_` prefix, and the creation tool is only one of them:

```
code_widget_create
code_widget_delete
code_widget_get
code_widget_list_items
code_widget_update
```

Besides `code_widget_create`, the group includes `code_widget_delete`, `code_widget_get`, `code_widget_list_items` and `code_widget_update`. With five entries, the code widget group has more tools than any other prefix among the 24 tools listed for the Miro connector.